While writing a methods section, a microbiologist needs to state which code and software packages produced Figure 2. She made it weeks ago with Claude Science in Claude and is scrolling through the chat for clues.

The **Details** view holds that record. She opens the figure and selects **Details** to see its version, when it was made, the code behind it and the packages that code used. This works for tables and other scientific results as well.

What it says about files depends on where the result was made. Figures, tables and protein structures made in the cloud also list the data files behind them. Figures and tables made on your own computer or server list the files that their code names.